**`enforceAnthropicSignIn`**

`enforceAnthropicSignIn` is a Claude Code managed setting that lets a session on a cloud provider or a gateway start only if the developer is signed in to the organization. Write the value without quotation marks, or Claude Code doesn't start:

```json
"enforceAnthropicSignIn": true
```

Don't set it on a computer that also runs Claude Desktop on the organization's provider. There, Claude Code also refuses the sessions that Claude Desktop starts, even for a signed-in developer. That stops sessions in the Claude and Code tabs, and scheduled tasks.